**What goes in the messages table?**

Designing the database for a flight rebooking agent on `claude-opus-5-5`, a backend engineer plans to save only visible replies and tool results. The reasoning parts of each response look like clutter she could skip.

Those parts are thinking blocks, which report the work Claude does before answering, and the schema needs room for them. During a tool loop, the stretch in which Claude calls a tool such as a seat search and the app returns the result, storing thinking blocks and sending them back to the Claude API is required.

Outside a tool loop, such as when the traveler sends a new message after a finished answer, returning them is recommended rather than required. The models that keep earlier thinking blocks use that reasoning in later turns. Saving the blocks for every turn covers both cases.